# Exercise: port a weather lookup from Claude Sonnet 5 to Claude Sonnet 5.6

This Python SDK call works on Claude Sonnet 5. Suppose `tools` holds user-defined tools, including `get_weather`.

```python
client.messages.create(
    model="claude-sonnet-5",
    max_tokens=1024,
    tools=tools,
    tool_choice={"type": "tool", "name": "get_weather"},
    messages=[{"role": "user", "content": "What's the weather in Paris?"}],
)
```

**Task 1. Predict the result of changing only the model ID.**
The API returns a 400 error reading `tool_choice: type "tool" and "any" are not supported for this model.` Switching the type to `any` fails identically, and so does a token counting request.

**Task 2. Rewrite the call.**

```python
client.messages.create(
    model="claude-sonnet-5-6",
    max_tokens=1024,
    tools=[{**tool, "strict": True} for tool in tools],
    tool_choice={"type": "auto"},
    messages=[
        {
            "role": "user",
            "content": "What's the weather in Paris? Use the get_weather tool.",
        }
    ],
)
```

The choice becomes `auto`, the prompt says when to use the tool, and strict tool use is turned on.

**Task 3. List what the rewrite still lacks.**

- Every object in a strict tool's schema needs `additionalProperties: false`. Strict tool use supports only a subset of JSON Schema, and the tool's schema keywords and response handling need updating.
- Under `auto`, Claude Sonnet 5.6 can reply without calling `get_weather`, so the caller needs a branch for that outcome.
- Production requests should set an effort level and leave room for thinking. Otherwise the response can stop ahead of the tool call.

**Task 4. Decide whether the list comprehension suits a larger agent.**
It marks every tool strict, but `strict: true` belongs only on tools that need it. The MCP, computer use, and browser use toolsets don't accept the flag.